**Q: Claude Sonnet 5.6, too much thinking. Prompt fix or parameter fix first?**

Parameter first. On Claude Sonnet 5.6, begin by setting `effort`, the Claude API parameter that guides thinking depth, to `low`, and see whether the amount of thinking is acceptable. If you want it reduced further, add a prompt as the second step, specifically the one that was tested on Claude Sonnet 5.6. The best control for thinking differs from model to model, so for this one the order is `low` effort, then the model-tested prompt.